**Headers for a Zoom Video SDK Windows C++ app?**

The C++ quick start in the Zoom plugin's `video-sdk/windows` skill, from Anthropic's knowledge-work-plugins repository, opens with four includes and one macro:

```cpp
#include <windows.h>
#include "zoom_video_sdk_api.h"
#include "zoom_video_sdk_interface.h"
#include "zoom_video_sdk_delegate_interface.h"

USING_ZOOM_VIDEO_SDK_NAMESPACE
```

One of the includes is the Windows header, `windows.h`. The other three are Zoom Video SDK headers: `zoom_video_sdk_api.h`, `zoom_video_sdk_interface.h` and `zoom_video_sdk_delegate_interface.h`. The `USING_ZOOM_VIDEO_SDK_NAMESPACE` macro follows the includes, on its own line with no semicolon, and comes before the code that creates the SDK object with `CreateZoomVideoSDKObj()`.